**Linked billing spend cap: allowed values and alert thresholds**

A Linked billing spend cap (Claude Platform, beta) is the monthly amount that a customer lets an app bill. The Console accepts whole dollars. The lowest value is $0 USD, which refuses every request, and once the app is live there is no practical maximum. Anthropic emails the customer's Admin and Billing members twice: when spend reaches 80 percent of the cap and when it reaches the cap. A $0 USD cap produces neither email.